**Customers and end users alike**

Whether a government's request concerns a customer of Anthropic or an end user of Anthropic's services, the same protection applies: valid legal process is needed before information is disclosed, apart from emergencies involving possible imminent physical harm or death that prompt disclosure may avert. End users are named explicitly alongside customers, so both fall within the scope of Anthropic's policy on governmental requests for user information.